Typing `/deep-research` into the Claude message box is the keyboard route to a feature you can also reach with the mouse. For the click-based route, find the **+** button beneath the message box and open it. Either path, in the unified Claude experience that puts chat and Cowork into a single conversation, leads to the same feature, which is named **Research**.